Someone who has copied and pasted the text they want Claude to summarize needs no PDF handling and can simply set `text = <text blob>` in Python, substituting the pasted content. Starting from a PDF takes more work: the text has to be pulled out of the file, cleaned, and readied as model input. The Claude Cookbook guide "Summarization with Claude", published August 7, 2024, groups those three PDF tasks under the name data preparation.